A researcher launches a batch of confined analysis commands at once on her Windows workstation. Now and then, file reads and writes outside the sandbox pause for a few seconds, and she starts to suspect her disk.

The sandbox is a possible cause. She runs the Anthropic Sandbox Runtime (srt) with its experimental MXC backend, chosen through `windows.backend: 'mxc'`, which runs commands in an MXC BaseContainer. Among the known limitations that the srt README lists for this backend is that host file I/O, meaning file input and output on the machine outside the container, can stall for several seconds while several sandboxed commands run at once.

The stated condition is concurrency. To see whether her pauses match this limitation, she can check whether they occur during the periods when several sandboxed commands are running together.